**Decision guide: responding to errors from the Access Transparency transparency log**

The transparency log (beta) is a tamper-evident record of Access Transparency events, served by the Compliance API to eligible customers. All of its endpoints, the text and binary ones included, report failures in the standard Compliance API JSON error envelope. Use the status code to choose between waiting and fixing something.

**Wait and retry**

- `429` means that you are rate limited. The limit is the Compliance API's own, shared and counted for each parent organization. Honor `retry-after`.
- `503` means that the log is temporarily unavailable. Retry with backoff.

**Fix the credential**

- `401` means that the key is invalid, deactivated or expired.
- `403` means that the key lacks the required scope. Use a Compliance Access Key with `read:compliance_activities`, as you do for the Activity Feed. No log-specific permission exists to request: feed access, through the organization or its parent, grants the full log, including event fields in entry bundles.

**Fix the request or the setup**

A `400` has several causes:

- `anthropic-version` is empty or names an unavailable version.
- `organization_id` is malformed, or a parent-organization key left it out.
- A query parameter is unknown, or one of the endpoint's own parameters is invalid.
- The Compliance API is not enabled.
- The Compliance API is on for your organization but off for its parent, and the key covers the whole parent organization.

**Investigate**

A `404` needs more thought. It appears when the key is absent or is not a Compliance Access Key or Console Admin API key. With a valid key, it means that there is no readable log or that the requested position is not available. An out-of-scope organization, a nonexistent one and one whose log is not yet created deliberately give the same answer.